**When users reach their work through a link to a home**

On some SSH hosts, users get to their files through a symbolic link that ends in a home directory or a folder above one. For Claude Desktop SSH remote sessions, the administrator skips both link and target and names a subfolder from the tilde, like `~/projects`. A link that ends in a hidden home folder such as `~/.ssh`, or somewhere beneath one, is skipped along with its target too; users move to a visible folder other than their home. Those replacement folders are what go in `allowedWorkspaceFolders`.